## Questions and Answers: Credentials, Service Accounts and Invites in the Claude API's Organization Endpoints

**Can an Admin API key manage federation issuers?**
No. The endpoints under `/v1/organizations/federation_issuers` do not accept Admin API keys. The caller must present an OAuth access token that has the `org:admin` scope.

**Is the answer different for federation rules?**
It is the same. Everything under `/v1/organizations/federation_rules` needs the `org:admin` OAuth token, and that includes the endpoints that add, list and remove a rule's workspaces. Admin API keys are not accepted there either.

**Where does such a token come from?**
There are two routes. One is running `ant auth login --scope org:admin`. The other is a workload identity federation (WIF) rule. The guide "Manage WIF with the Admin API" is the linked reading.

**How are service accounts created and listed?**
Create Service Account is `POST /v1/organizations/service_accounts`, and List Service Accounts is `GET /v1/organizations/service_accounts`. Each requires the `org:admin` OAuth token from one of the two routes above, and neither takes an Admin API key.

**How is a person invited to the organization?**
Create Invite, `POST /v1/organizations/invites`, invites a user by email. List Invites, `GET /v1/organizations/invites`, shows the organization's invites.

**What can be done with a single invite?**
Get Invite retrieves it by ID through `GET /v1/organizations/invites/{invite_id}`. Delete Invite uses `DELETE /v1/organizations/invites/{invite_id}` and deletes a pending invite.

**Do pending invites affect the member limit?**
Yes. Pending invites count toward the member limit that Anthropic set for the organization. The error code for having reached that limit is `org_member_limit_exceeded`, with HTTP status 400.